A backend engineer at a dental-supply wholesaler, whose services are all written in Go, has started drafting a polling loop so that an agent's commands can execute on her servers. She estimates a week of work.

She may not need it. For self-hosted sandboxes in Claude Managed Agents (beta), that loop is called an environment worker: it claims queued sessions, runs the tool calls locally and posts the results back. Prebuilt workers ship in the `ant` CLI and in the Python, TypeScript and Go SDKs, so her Go stack is covered. The CLI version starts with one command:

```bash
ant beta:worker poll --workdir /workspace
```

If she'd rather run on a sandbox provider, Cloudflare, Daytona and Modal are among those that publish their own platform guides. The exception is Claude Models on Google Cloud (Anthropic managed), where you write your own worker that calls the Environments Work endpoints.